On the Claude API, `claude-sonnet-5` (Claude Sonnet 5, launched June 30, 2026) rejected two kinds of request settings with a 400 error. The first was manual extended thinking, in which the request set its own thinking token budget:

```
thinking: {type: "enabled", budget_tokens: N}
```

The second was any non-default value for one of the sampling parameters `temperature`, `top_p` or `top_k`. Either setting alone was enough to trigger the error, so code being migrated to Claude Sonnet 5 had to be checked for both.